Claude Code monitoring and its Cowork counterpart, Cowork's OpenTelemetry logging, offer an OpenTelemetry-based alternative to the Compliance API session endpoints for those two products. They push data to an OTLP collector that the organization runs, whereas the session endpoints are queried over HTTPS. For retrieving session content, Anthropic recommends the Compliance API, whose session endpoints are available only to Claude Enterprise organizations.